**Q: What stops malicious text in an issue or a build log from getting Claude Code to ship content somewhere, under the HIPAA example settings?**

Only the sandbox network allowlist limits where the content goes, according to the HIPAA settings example README in the anthropics/claude-code repository. The README lists injected instructions among the things its files don't cover. It warns that content Claude Code (local mode) reads from repositories, issues, and CI output can direct Claude to move content through the developer's own shell and Git. The allowlist is `sandbox.network.allowedDomains`, where the example has you enter your Git host and package registry. A sandboxed command can still send data to any host on that list, including other repositories on the same Git host.